A new user creating an account for Anthropic's consumer product has to confirm, during account setup, that they are 18 or over. That confirmation step reflects the age limit on Claude, which is offered only to people over 18. Someone who is 17, for example, falls below the limit and is not among the people Claude is available to.